**Q: I've maintained lenient JSON parsers before. In the Anthropic TypeScript SDK's vendored partial JSON parser, `[12 3]` still fails to parse rather than collapsing into a single number, right?**

Yes, it still fails. In the copy of `partial-json-parser` kept at `src/_vendor/partial-json-parser` in the Anthropic SDK for TypeScript (`@anthropic-ai/sdk`), the `generate` function keeps adjacent scalars apart. Scalars here are single values such as the numbers `12` and `3`, which appear side by side in this input with no comma between them:

```
[12 3]
```

Because `generate` does not run the two values together, `JSON.parse` still rejects this input. The behavior of `generate` is one of the local changes made to the vendored `parser.ts`.